Enterprise Frontier Safeguards affects two decisions when you set up zero data retention (ZDR) for end customers, your company's customers, on Amazon Bedrock. The first is account selection: an AWS account already serving end customers with Enterprise Frontier Safeguards shouldn't be your ZDR account, so pick another. The second is the retention mode, which the setup normally sets to `none`. Where the account or a project was set up for Enterprise Frontier Safeguards, ask your Anthropic account team before changing that mode.